**The budget amount field in each SDK**

`max_list_cost.amount` sets a session budget in Claude Managed Agents (beta) when the session is created. Java and PHP spell it `maxListCost.amount`, while C# and Go spell it `MaxListCost.Amount`. The value is a string that holds a whole number of US cents, so `"125"` means $1.25 USD. Spend is measured at public list prices. The final total can be higher than the cap, because requests already in progress can complete and their tool calls still run.